The operator of a vending-machine fleet has a Java service that asks Claude to write restocking notes. One SDK method wants a `JsonValue` argument, and the developer is searching for separate boolean, number and string wrapper types to hand it. The Anthropic Java SDK covers all of these with one method: `from(...)` on `com.anthropic.core.JsonValue` is the most straightforward way to create such a value, and the Java argument determines which kind of JSON results.

```java
import com.anthropic.core.JsonValue;

JsonValue text = JsonValue.from("Hello World!"); // JSON string
JsonValue amount = JsonValue.from(42);           // JSON number
JsonValue flag = JsonValue.from(true);           // JSON boolean
JsonValue nothing = JsonValue.from(null);        // JSON null
```

Quotation marks in the Java argument matter. `JsonValue.from(42)` yields a number, while `JsonValue.from("42")` passes a Java string and yields a JSON string. A null takes the same route, with `null` as the argument.